Four of the six settings levels that can supply a Claude Tag guest policy or `instructions` text come with an identifier in the Anthropic Terraform provider: the channel (`slack_channel`), Grid channel (`slack_grid_channel`), parent channel (`slack_parent_channel`) and workspace (`slack_workspace`) levels. The other two have nothing nested inside them in the schema, so there is no identifier to read there. Under `items.sources.guest_policy` and `items.sources.instructions` in the `anthropic_beta_claude_tag_slack_workspaces` data source, those two empty levels are `default` and `slack_default`.